# Genspark's Two Architectures Compared

Genspark, an AI workspace company profiled in an Anthropic customer story, replaced its original workflow design with the Super Agent in early 2025. The two designs differ in who chooses the next step.

| | Original architecture | Super Agent |
|---|---|---|
| Structure | A directed graph of predefined workflow nodes | An agent loop, in which a model decides each next step |
| CTO Kay Zhu's image | A train on a rail | An experienced driver with a GPS and a goal in mind |
| When something goes wrong, in Zhu's words | "the train gets flipped" | "it will find a way out" |

**The workflow graph.** This design took Genspark to millions of users before it hit a ceiling. Zhu called it "too rigid" and said that it "often broke on edge cases." It sent simple questions through too many steps, and it had no way to route hard questions around the walls that they hit. Zhu granted that the train runs very fast if everything goes well.

**The Super Agent.** The newer design is model-agnostic, which means that different frontier models do different jobs. Claude holds two central roles. It runs the agent loop, deciding at each step which of the 150+ available tools to call next, when to gather more information, when to backtrack, and when to summarize and return a result. It also generates the code that produces the AI slides, AI spreadsheets and AI documents that users see. For the most demanding planning problems, Genspark fans out to multiple frontier models in parallel and has Claude reconcile their plans into one.

**What Zhu concludes.** The move to an adaptive runtime changes what a startup competes on. "Nobody really has a moat anymore," Zhu said. "The moat is execution speed."